A diagnostic setting for the `AuditEvent` log category is a prerequisite on any Azure Key Vault that holds a key for Claude's customer-managed encryption keys (CMEK). With the setting in place, Anthropic's operations on your key leave an audit trail. If the vault has no such setting, those operations leave none, so confirm that it exists before you start the CMEK setup for Claude Platform or Claude Enterprise.